"Compact again" describes repeating compaction on demand, the beta Claude API feature that returns a block summarizing older turns. After a first round, the conversation begins with that compaction block in `messages`. New turns then pile up behind it, and when the conversation has grown long once more, the application can compact it another time even though it already starts with a block.